Ibrahim was on his eleventh rewrite of the `description` for a lab-inventory Agent Skill, and the pass rate had not moved in days. He was planning a twelfth.

For the optimization loop, in which an author evaluates a description, studies failures and revises, five iterations are usually enough. When performance isn't improving, the issue may lie with the eval queries and not with the description. They can be too easy, too hard, or poorly labeled.

Ibrahim stopped rewriting and reread his query file. One prompt marked `"should_trigger": true` asked for something his skill did not cover at all, and two negatives were so unrelated that they tested nothing. He corrected the label and replaced the weak negatives before touching the description again.